**From requirement to configuration: "new MCP tools stay off until reviewed"**

A platform group sets one rule for all its Claude Managed Agents (beta) agents: when the operator of a Model Context Protocol (MCP) server adds a tool, the agent must not get it before someone reviews it. The same configuration also serves an agent that needs only a few of a server's many tools.

The rule maps to the `mcp_toolset` entry, which controls one server's tools. Disable tools by default, then enable chosen ones:

```json
{
  "type": "mcp_toolset",
  "mcp_server_name": "github",
  "default_config": { "enabled": false },
  "configs": [{ "name": "list_issues", "enabled": true }]
}
```

The infrastructure team uses the Terraform provider, where the agent is an `anthropic_beta_agent` resource. Its `tools` argument nests an `mcp_toolset` object where JSON uses a `"type"` key:

```hcl
tools = [
  {
    mcp_toolset = {
      mcp_server_name = "github"
      default_config  = { enabled = false }
      configs         = [{ name = "list_issues", enabled = true }]
    }
  },
]
```

Application teams set the same fields under their SDK's names.

| JSON field | Java, PHP | C# | Go |
| --- | --- | --- | --- |
| `mcp_servers` | `mcpServers` | `McpServers` | `MCPServers` |
| `mcp_server_name` | `mcpServerName` | `McpServerName` | `MCPServerName` |
| `default_config.enabled` | `defaultConfig.enabled` | `DefaultConfig.Enabled` | `DefaultConfig.Enabled` |
| `permission_policy` | `permissionPolicy` | `PermissionPolicy` | `PermissionPolicy` |

C# and Go capitalize the remaining fields identically as `Tools`, `Type`, `Name`, `Configs` and `Enabled`. They differ on a server's endpoint field, which is `Url` in C# and `URL` in Go.